Someone who wants Claude to search the machine learning and AI literature can add a connector built for that job from the Claude marketplace. The connector offers literature search across 2.3 million papers, and according to its listing it supplies full text, profiles of authors and research directions alongside the search results. Its name on the marketplace is Lacuna Research.